While tidying a Claude Code mod, a plugin that draws a counter pane, Aisha moved the plugin's name into a shared variable and changed a declaration from `const` to `let`. Now `claude plugin validate` fails with `takes a source the scan can read`.

Both edits touch an `atom` call, the helper that names a `$.state` value (reactive state that lasts for a session) and gives its default. Two rules apply to that call:

- The result of each `atom` call must be held in a `const`. Declaring it with `let` causes the error that Aisha saw.
- `plugin` and `key` must be written as string literals, because `claude plugin validate` reads them from the mod's source code. The shared variable has to go too.

The corrected JavaScript line:

```javascript
const count = atom({ plugin: 'hello-tabs', key: 'count' }, 0)
```